`GoogleCloudClientOptions` is an optional value for `AnthropicGoogleCloudClient`, the Anthropic C# SDK client for Claude Models on Google Cloud (Anthropic managed). Setting `WorkspaceId` on it is one way to specify the workspace, and setting the `ANTHROPIC_GOOGLE_CLOUD_WORKSPACE_ID` environment variable is the other. The client comes from the `Anthropic.GoogleCloud` package and is in beta. The Google managed offering uses a different package, `Anthropic.Vertex`.